A novel-editing assistant holds conversations that run for dozens of turns. Its developer notices that input grows faster than the visible chat suggests, and that less room is left for new chapters.

Part of that growth is past reasoning. With the Claude Messages API, an app that continues a conversation sends each full response back in `messages`. This includes the thinking blocks, which hold Claude's reasoning apart from its answers. Those earlier blocks remain in the conversation and are counted as input.

Thinking block clearing is the Claude Platform feature that frees this context space. It suits the editor better than a home-made cleanup that rewrites history, because blocks should be sent back unchanged, and altering earlier messages can make later thinking blocks invalid.